Five minutes and 250 meetings are the lag-detection settings in the Zoom plugin's example architecture for distributed meeting creation, published in anthropics/knowledge-work-plugins. A lagging meeting is one whose locally stored state has fallen behind. The dependencies involved have these shapes:

```ts
stateStore: { listLagging: (ageMs: number, limit: number) => Promise<Array<{ meetingId: string; hostUserId: string }>> };
reconcile: (meetingId: string, hostUserId: string) => Promise<void>;
```

A call to `stateStore.listLagging(5 * 60_000, 250)` supplies the list, and `reconcile` runs on the meetings one after another rather than in parallel. The scheduler function that performs both steps is named `reconcileLaggingMeetings`.